A pet-insurance chatbot is being ported to Claude Platform on AWS, and its weekly consumption chart pulls from `/v1/organizations/usage_report/messages`. That path is the usage endpoint of the Usage and Cost API, the legacy API for this data. It is listed as callable on Claude Models on Google Cloud (Anthropic managed), but it is not among the Admin API endpoints available on AWS.

The chart should move to the Usage and Cost Analytics API, which is in beta and tracks an organization's usage and costs through two endpoints:

- `/v1/organizations/analytics/usage`
- `/v1/organizations/analytics/cost`

Both can be called on Claude Platform on AWS and on Claude Models on Google Cloud (Anthropic managed), so the same paths would serve either platform. On each one, requests go to the platform's base URL with the platform's credentials.